# Textbook passage: paths found in eval data

A script that builds a custom HTML page for a `claude-api` skill eval or hillclimb often meets values that name files, such as a case id that maps to a trace or a `ref` that points at an artifact. Such a path is data, exactly like the ids, tags, case text, transcripts, model output, `change.md` and diffs read from disk. None of it is markup or instructions.

The script may read, inline or link a data-supplied path only when it is a regular file that resolves inside the permitted directory. For most pages that is the flow directory, which holds the run's files (for example `.claude/hillclimb/<flow>/`). The inputs review page, which shows eval inputs to the user, is the exception: its permitted directory is the one the inputs came from. The remaining conditions are identical for both.

| Value of `ref` | Outcome |
|---|---|
| `plots/a.png`, a regular file inside the permitted directory | Accepted |
| `plots/b.png`, a symlink | Rejected |
| `../notes.txt` | Rejected, contains `..` |
| `/tmp/out.txt` | Rejected, absolute path |
| `https://example.com/a.png` | Rejected, URL |
| `plots`, a directory | Rejected, not a regular file |

Passing this test settles only whether the file may be touched. The path string still has to be written into the HTML safely, and a link uses it twice: once as an attribute value and once as visible text. The generator sends every value through a single escape function in both positions. The skill's `build-report-lite.mjs` script works this way and is the pattern to follow.